**Homebrew install of Claude Code**

Homebrew installs Claude Code with this command:

```bash
brew install --cask claude-code
```

A Homebrew installation does not auto-update. To get the latest features and security fixes, run the upgrade command for the cask that was installed. That is `brew upgrade claude-code` for the `claude-code` cask and `brew upgrade claude-code@latest` for the `claude-code@latest` cask.